A podcast network wants an agent that prepares episode background material by itself. The developer knows Messages API tool use and expects to assemble a list of tools one by one before anything can start. He also needs the agent to query the network's episode archive.

Claude Managed Agents comes with a built-in toolset, and Claude uses it autonomously within a session. That covers the wish for an agent that works without being directed at every step.

The episode archive is specific to the network, so it calls for a custom tool, meaning one that the developer defines. Managed Agents has its own way to add custom tools. He should follow the Tools page for Claude Managed Agents, which describes both the built-in toolset and that method.